**Q: My Claude Managed Agents session hit its budget and shows `budget_reached`. I sent `user.interrupt`, got no error, but can't find the event anywhere. Did it get lost?**

Nothing went wrong. When a session is paused at its budget, `user.interrupt` is accepted and then ignored. The event is never persisted, which explains why you can't locate it, and it changes nothing about the session.

That includes outcomes, the rubric-graded iterate loops started with `user.define_outcome`. An interrupt normally marks an active outcome with `span.outcome_evaluation_end.result: "interrupted"`, but one sent during a budget pause does not set that mark.